Release notes, files, version numbers, display names, descriptions and component lists (skills and commands, for example) all belong to a plugin version in the Plugins API, and a Claude Enterprise organization's own key can encrypt every one of them. A Security posture attestation gets narrower treatment, since that key protects its comments and nothing else in it. Both rules describe the coverage of CMEK, short for customer-managed encryption keys.